Screenwriters use Thandiwe's app to develop heist and thriller plots. Her code pulls text out of each response without checking how it ended, and a retry helper dates from an earlier preview. She is moving to Claude Sonnet 5.6.

Running `/claude-api migrate`, from the `claude-api` skill bundled with Claude Code, addresses refusals in two ways. First, it adds a check for `stop_reason: "refusal"` before any response content is read, and it updates fallback code written against earlier preview shapes.

Second, it adds code that retries refused requests, using server-side fallback (typically `fallbacks: "default"`), the SDK middleware, or a fallback credit. This fallback setup applies to these target models:

- Claude Fable 5.2, 5.1 and 5
- Claude Opus 5.6, 5.5 and 5
- Claude Sonnet 5.6 and 5.5

Claude Sonnet 5.6 is on that list, so her app gets both changes.